**Existing `ant__` custom tools and agent updates**

The `ant__` prefix isn't allowed on new custom tool names in Claude Managed Agents (beta), but an existing custom tool might already start with it. An agent holding such a tool accepts an update under one condition: the update must send `tools` (`Tools` in C# and Go) without that name. Rename the tool or remove it as part of the next update you make to the agent.